**Question:** I'm new to chart review and saw a code starting with E08. I assumed it was Type 2 diabetes. Can Claude show me everything in that group?

**Answer:** E08 is the ICD-10 category for diabetes due to an underlying condition; Type 2 diabetes is E11. To list what falls under E08, use the ICD-10 connector in Claude and ask, "What ICD-10 codes exist in the category E08 for diabetes due to underlying condition?" The same wording works for other diagnosis categories. The connector's `get_by_category` tool browses ICD-10-CM diagnosis codes by 3-character category or by a single-letter chapter, such as "E" for endocrine diseases. Results come from the 2026 code set.